How the target service authenticates settles which vault credential type to store for an end user in Claude Managed Agents (beta). A CLI, SDK or direct API call relying on an environment variable calls for `environment_variable`, with the caveat that this type is not yet supported on self-hosted sandboxes. An MCP server taking a fixed bearer token calls for `static_bearer`, and one using OAuth 2.0 calls for `mcp_oauth`. If the agent should reach an OAuth-protected MCP server under its own identity rather than a user's, storing no token, the type is `wag`.